To learn whether a mistyped ID or a missing setup step was behind a `404`, a sports-league scheduling company's developer tried comparing responses for several organizations and found no difference. That is deliberate. On the Access Transparency transparency log endpoints (beta, Compliance API), a valid key can receive `404` when there is no log it can read, and three cases look alike: the organization is outside the key's scope, it does not exist, or its log has not been created yet. A log is created when the first Access Transparency event is recorded after enablement.

One suspect can be ruled out. Having stopped using Access Transparency does not cause this response, because that organization's log continues to be served through the same endpoints. If Access Transparency is enabled again later, the same log continues.